**Estimating a ticket: what has to exist before Claude federation on AWS can start?**

*PM-turned-dev here, sorry if this is basic! Our ECS task should call the Claude API through Workload Identity Federation, and I want to list the blockers up front.*

Put three items on the ticket. First, the workload needs an attached IAM role; that holds for an ECS task like yours and equally for an EKS pod, Lambda function, or EC2 instance. Second, the `aws` CLI or an AWS SDK must be available inside the workload. Third, whoever does the setup needs Claude Console permission to create service accounts, federation issuers, and federation rules for your Anthropic organization. It also helps if that person already understands those three concepts.